First use has an exact meaning for an Amazon S3 bucket in Enterprise Frontier Safeguards (beta) customer-owned storage. In the Claude Console, it happens when you select the bucket for a workspace and save, or when you create a workspace with the bucket. In the Admin API, it is the first attach request that succeeds. At that moment the bucket, its name, its key, and its roles become tied to the Anthropic organization, a tie to treat as permanent. Do not plan for a different organization to use any of them for customer-owned storage.